Lena's nightly job for a translation agency measures thousands of prompts before processing them. One morning the log shows a long run of 429 responses, and since her script records only the status number, she cannot say what lay behind them.

The job calls the Claude API's token-counting endpoint, `POST /v1/messages/count_tokens`. Among the endpoint's specific error codes, `enforced_spend_limit_reached` is the one that comes with HTTP status 429. It shows up in the response body as the value of `error.details.error_code`.

Because the endpoint can also return the general HTTP errors that any method can, Lena should check the body rather than infer the cause from the number. She changes her script to read `error.details.error_code` on every 429 and to flag `enforced_spend_limit_reached` separately in the morning report.